**Self-test: five true-or-false statements about Claude Messages API stop reasons**

These statements assume requests that do not enable Resumable Messages (beta).

**1. With strict tools, a `max_tokens` stop needs a retry only when the last block is `tool_use`.**
False. The response can omit the cut-off call, so any `max_tokens` stop calls for a retry with a higher limit.

**2. A request with `stop_sequences=["END", "STOP"]` can learn which string ended the output.**
True. When `stop_reason` is `stop_sequence`, the response's `stop_sequence` field names the custom string that fired.

**3. After a waiting server tool runs, its result should be merged into the message that holds the call.**
False. A server tool waits when Claude calls it in parallel with a client tool that your code runs. Once your results arrive, the API adds them to the unfinished turn, runs the tool and continues, and for a directly called tool the next response begins with its result block. Later requests keep the first response, your `tool_result` message and the next response as three messages in that order.

**4. In programmatic tool calling, sending results starts a deferred tool.**
False. The code in the `code_execution` tool, named in the `tool_use` block's `caller` field, is already under way and paused. Your `tool_result`-only message, sent with the `id` from the response's `container` field, resumes it. Its own result block comes when the code finishes, which can take several rounds.

**5. A short note can follow the `tool_result` blocks while a server tool waits.**
False. That content ends Claude's turn, and the request fails. Continue until `stop_reason` is neither `tool_use` nor `pause_turn`, then add the note as a new user message in the same `messages` list.